# Recipe cards: task budgets, context editing and cache diagnostics in Java

These three recipes cover Claude API features in the Anthropic Java SDK. Two need the beta endpoint, `client.beta().messages()`, and one uses the non-beta `client.messages()`.

## Card 1: task budget (beta)

Build from the inside out. Start a `BetaTokenTaskBudget`, hand it to `taskBudget(...)` on a `BetaOutputConfig` builder, and give the result to the request's `.outputConfig(...)`.

```java
.outputConfig(BetaOutputConfig.builder().taskBudget(BetaTokenTaskBudget.builder()...))
```

## Card 2: context editing (beta)

1. Choose an edit strategy. The SDK has two classes for it: `BetaClearToolUses20250919Edit` and `BetaClearThinking20251015Edit`.
2. Build the trigger as its own object, a `BetaInputTokensTrigger`.
3. Pass that object to the edit's builder. Do not look for `.inputTokensTrigger(N)` there, because the edit builder has no such shortcut.
4. Attach the configuration with `.contextManagement(BetaContextManagementConfig.builder()...)`.

Running `javap` on the edit and trigger classes prints the exact setter names.

## Card 3: cache diagnostics (non-beta)

Mark the block to be cached with `CacheControlEphemeral`. Then add a `DiagnosticsParam` through `.diagnostics(...)`. On the opening turn the previous message id is `null`, and it must be cast:

```java
.diagnostics(DiagnosticsParam.builder().previousMessageId((String) null).build())
```

A bare `null` makes the call ambiguous, which is why `(String)` is there. From the second turn on, supply the id of the earlier message, held here in `previous`:

```java
.diagnostics(DiagnosticsParam.builder().previousMessageId(previous.id()).build())
```